Zoom's embedded browser, where Zoom Apps run, uses a different engine on each platform, according to the architecture reference in the partner-built Zoom plugin (Anthropic's knowledge-work-plugins repository):

- Windows runs WebView2 (Chromium), described as modern with good DevTools.
- macOS runs WKWebView (WebKit), with Safari-like behavior.
- iOS runs WKWebView in a mobile viewport.
- Android runs WebView in a mobile viewport.
- Some surfaces run CEF (Chromium Embedded), and camera mode is one of them.